The Zoom plugin's ui-toolkit skill sorts framework-specific issues with the Zoom Video SDK UI Toolkit by framework. For React it names SSR (server-side rendering), hydration and cleanup. For Vue it names reactivity and lifecycle. For Angular it names module imports and AOT (ahead-of-time compilation). For Next.js it names the App Router and `basePath`, the setting used when deploying under a subpath.